How you enable metrics on a self-hosted Claude Managed Agents server decides who can read them, since no credential is requested. Setting `OTEL_METRICS_EXPORTER` to `prometheus` without an address keeps them on `localhost`, limited to that machine. Enabling them with the server Helm chart opens a port on each server pod, available to whatever can route to the pod's address; a NetworkPolicy is what blocks such traffic. Either way, this is the optional Prometheus metrics endpoint, which is off until enabled and uses port 9464.